**I'm the Owner and all the Claude Tag configuration lands on me. Can someone else take over bundles and settings without becoming an Owner?**

On the Enterprise plan, yes. Give that member of your Claude organization a custom role that includes the **Claude Tag Admin** permission, which is available on Enterprise. That makes them a Claude Tag admin.

Without holding the Owner role, a Claude Tag admin manages bundles (named sets of connectors, repositories, allowed domains, plugins, and instructions for one kind of work), chooses where those bundles apply, and edits workspace and channel settings. Adding and removing channel managers takes one more setting: the admin's role must also set **Identity & Access** to **Can manage**.